# The "How AI works" collection on Claude Academy

Claude Academy has a collection called "How AI works," whose purpose is to teach how AI models work. Its material is grouped into three parts: "Learning the basics," "Capabilities and limitations," and "Going deeper."

"Learning the basics" holds three items, each titled as a question. The first, "What happens when you talk to AI?", is a video. After a person sends a message, there is a moment when the AI appears to be "thinking," and the video walks through what is going on under the hood at that point. The other two items are "Can you trust what AI tells you?" and "What does AI know about me?".

The second part, "Capabilities and limitations," opens with "AI capabilities and limitations." That item helps a learner form an accurate mental model of what large language models can and cannot do. It covers five topics: next-token prediction, knowledge, working memory, steerability, and context limits.

"Going deeper" turns to Claude specifically. One of its items, "Tokens: why some inputs cost more than others," is about the token, the unit in which Claude usage is measured. A reader learns what a token is, how to predict the number of tokens that a piece of text will use, and how tokens encode meaning.